**Q: Our Claude Code plugin lives in a subfolder of a larger Git repo. How do I record where its source code is?**

Use the `repository` field in `plugin.json`, which gives the source code location. The manifest reference in Anthropic's plugin-dev plugin allows two formats. The detailed object format fits your case, since it has a `directory` key alongside `type` and `url`:

```json
{
  "repository": {
    "type": "git",
    "url": "https://github.com/user/plugin-name.git",
    "directory": "packages/plugin-name"
  }
}
```

The shorter format is a single URL string:

```json
{
  "repository": "https://github.com/user/plugin-name"
}
```

The reference lists source code access, issue reporting, community contributions, and transparency and trust as the field's use cases.